Before reaching Next Token Prediction or the other core topics, a learner in Claude Academy's "AI Capabilities and Limitations" course meets three introductory lessons. First is "Intro to AI Capabilities and Limitations", next is "What We Mean by AI", and third is "How AI Gets Its Character". The course groups them under the heading "Getting started".